Twelve cases scored zero in the latest test of a Claude-powered game-dialogue writer. The designer started rewriting the prompt, then found that some of those cases had never received a response at all.

Zeros with different causes need different handling, and the score column alone cannot distinguish them. An eval for a Claude app should therefore record a failure class, a label for why the attempt failed, on every failed attempt. There are four classes:

- refusal
- harness-or-serving error
- timeout
- genuine failure

The harness is the eval's own machinery around the app. With the class stored alongside each attempt, the designer can separate dialogue that was actually poor from requests that were refused, errored or ran out of time, and handle each group on its own terms.